Seeing a higher `cache_read_input_tokens` and an equally lower `cache_creation_input_tokens` in a retry's `usage` does not mean the cache write was skipped. When a refused Claude request is resent to another model with a credit token, the write still happens, which leaves the cache readable for the next turn on that model. What moved is the billing category of those tokens. This accounting comes from fallback credit, a Claude Platform beta with the header `fallback-credit-2026-07-01`.